**Q: I figured the Anthropic Python SDK's MCP converters just skip anything Claude can't take, like an audio clip. Is that right?**

No, they raise an exception. The conversion functions in `anthropic.lib.tools.mcp`, which turn Model Context Protocol (MCP) types into Anthropic API types, raise `UnsupportedMCPValueError` whenever an MCP value cannot be converted to a format the Claude API supports. Audio is one example of an unsupported content type, and an unsupported MIME type triggers the same error.

So if you call `mcp_message`, `mcp_resource_to_content` or `mcp_resource_to_file` on values from a server whose output you don't control, `UnsupportedMCPValueError` is the exception to expect and handle. These helpers are installed with `pip install anthropic[mcp]` and require Python 3.10+.